**Q: I assumed strict tool use was something you only got by calling Anthropic directly. We're on Bedrock. Are we out of luck?**

You aren't. Structured outputs and strict tool use are generally available on Amazon Bedrock, just as they are on the first-party Claude API, Claude Platform on AWS, Google Cloud Vertex AI and Microsoft Foundry. Neither is a beta on any of the five.

The exception depends on your organization and the model family. In a CMEK (customer-managed encryption keys) organization, structured outputs and strict tool use are not available for Claude Fable or Claude Mythos models. If your organization is set up that way, don't design a Fable or Mythos integration around either feature.